**Sending JSON to Claude from a Python custom tool**

A Python handler in the Claude Agent SDK that needs to give Claude JSON should put the JSON string inside a text block:

```python
import json

data = {"unit": "fahrenheit", "points": [62.1, 63.4, 65.0, 64.2]}
return {"content": [{"type": "text", "text": json.dumps(data)}]}
```

Adding a `structuredContent` key, the separate JSON object for exact values, to the return dict would not work. The reason is the `@tool` decorator: of everything the handler returns, only `content` and `is_error` are forwarded.